Sprint planning has just ended at a game studio, and the scrum master needs a fresh round of hand testing set up for the new sprint. He also wants to correct details on an older round, without touching any individual test's outcome.

Both jobs are run-level metadata changes, meaning they concern the manual run itself rather than the cases inside it. The testdino-manual-runs skill, from the TestDino plugin, directs such changes to two TestDino tools: `create_manual_run` for a new run and `update_manual_run` for an existing one. His first request matches one of the skill's examples:

```text
create a manual run for sprint MS-12
```

If either payload includes `tags` or `linkedIssues`, those fields must be JSON arrays. Work on a single case, such as assigning it or marking it failed, goes through a different tool, `update_run_test_case`.